Checking from a Bash or Zsh terminal that an LLM gateway accepts your credential, before you start Claude Code, takes one POST to `/v1/messages` with `max_tokens` of 1. The header depends on what the gateway reads. A gateway that takes keys in `x-api-key` is tested with this `curl` command:

```bash
curl -sS -w '\n%{http_code}\n' -X POST "$ANTHROPIC_BASE_URL/v1/messages" \
  -H "x-api-key: $ANTHROPIC_API_KEY" \
  -H "anthropic-version: 2023-06-01" \
  -H "content-type: application/json" \
  -d '{"model": "claude-sonnet-4-6", "max_tokens": 1, "messages": [{"role": "user", "content": "."}]}'
```

A bearer-token gateway uses `-H "Authorization: Bearer $ANTHROPIC_AUTH_TOKEN"` on that second line instead. The variables must already be exported in the shell.